**Q: I'm new to this. People keep saying "agent" when they talk about the Claude API. What do I actually hand to Claude to make one? Do I script each step?**

No, scripting each step gives you a workflow. An agent built on Claude has two inputs: a goal and a set of tools, meaning actions that Claude can call, such as getting the current date or creating a reminder. Claude then plans how to use those tools and figures out how to combine them to reach the objective.

For instance, you might supply `get_current_datetime`, `add_duration_to_datetime` and `set_reminder`, with the goal of setting a gym reminder for next Wednesday. You define no rigid sequence, and Claude decides which tools to call and in what order.